**Q: Ran a workflow via `claude -p` on Claude Code v2.1.271. Hit the usage limit, agents failed, no pause. Bug?**

That's expected. A dynamic workflow run pauses at a usage limit only when the session is signed in with a claude.ai subscription without usage-based billing and is either an interactive terminal session or a local session you started in the Desktop Code tab (v2.1.319 or later there). Non-interactive mode with `claude -p` or the Agent SDK doesn't qualify. Neither does a background session, a Remote Control session, or an agent team teammate session. In those cases the affected agent fails. To finish the run, ask Claude to relaunch the workflow after the limit resets.